Delight.ai's multi-model architecture assigns different work to different moments of a customer support conversation, according to Clara Park of Sendbird's AI/ML team. While a conversation is under way, the company runs safeguards against prompt injection, for example someone falsely claiming that a paid membership is free. Once the conversation ends, a separate analytics pass classifies topics, analyzes sentiment, and checks for hallucinations.